**Troubleshooting: an MCP conformance test seems to contradict the specification**

**Symptom.** Your Model Context Protocol (MCP) implementation fails a merged conformance test, yet your reading of the specification text says that your behavior is correct.

**Which one wins.** SEP-2484, the MCP Process proposal created 2026-03-27 (Final, kept as a historical record), makes conformance tests derived from the specification text and subordinate to it. If the two really disagree, the specification is authoritative and the test is the bug.

**What to do.** Open an issue in the conformance repository and cite the specific specification text that the test contradicts.

**"I filed an issue, but the test still counts."** Filing alone does not change the test's status. A test is considered disputed once a conformance maintainer applies the `disputed` label. From then until the dispute is resolved, it does not affect tier assessments under SEP-1730, the SDK Tiering proposal that measures SDKs by their conformance pass rate.

**Likely outcomes.** Most disputes end in normal issue triage, in one of three ways:

- The test is fixed.
- The specification is clarified.
- The dispute is closed with a rationale.

**When triage stalls.** Some disagreements are fundamental, meaning that you and the conformance maintainers cannot agree on what the specification means. Either party may then escalate to Core Maintainers for a ruling without the other's agreement. Joint escalation is preferred, because the aim is to resolve the ambiguity rather than to win the argument. A SEP sponsor whose scenario PR is blocked on non-technical grounds has access to the same escalation path.